**Q: Does Claude warn me if an artifact will show my data to other people?**

Yes, on first use. The first time you use a Claude artifact that has shared storage, Claude shows a confirmation explaining that your data will be visible to others using it.

Shared storage means everyone using the artifact sees and works with the same data, as on a game leaderboard. The alternative, personal storage, keeps each person's data private. Because the artifact's builder chooses which data goes where, check for shared storage before you enter anything sensitive. Storing data in artifacts works on Pro, Max, Ultra, Team, and Enterprise plans, on Claude on the web and Claude Desktop.